Managers at a dog-walking service want a chat command that answers, "How do our Claude security controls stand right now?" The developer's first draft replays every stored sign-off event and reports the last one for each control.

Those events, `org_security_control_attestation_updated` activities in the Compliance API's Activity Feed, describe changes to attestations on the Security posture page, and the feed leaves some changes out. Not all end dates get an activity, and nothing is recorded while the Compliance API is off. For current results on Claude Platform, the command should use the Security posture results endpoint and keep the feed for history. Joining the two needs care, because the results endpoint can omit a control that an activity names. When a `control` value from an activity has no match in the results, the command should handle the gap without failing.